A user whose first install of the Claude Code extension was version 2.1.339 or later, in desktop VS Code, gets the redesigned chat panel and sessions list without changing any setting. The default depends on the version that was installed first. For those users, the redesign that comes switched on is New Look.